In the Anthropic Python SDK, `client.organization.rate_limits.list()` returns every organization-level rate limit group from the Claude Rate Limits API. A `for` loop over the result fetches further pages automatically. Each entry exposes `entry.group.type`, `entry.models` and `entry.limits`, and each limit has `limit.type` and `limit.value`. The call belongs to the Admin API, and the default client reads the Admin API key from `ANTHROPIC_API_KEY`.

```python
import anthropic

client = anthropic.Anthropic()

rate_limits = client.organization.rate_limits.list()

for entry in rate_limits:
    models = f" ({', '.join(entry.models)})" if entry.models else ""
    print(f"{entry.group.type}{models}")
    for limit in entry.limits:
        print(f"  {limit.type}: {limit.value}")
```